Knowing when to quit reading a Claude Managed Agents session stream comes down to two situations: the session has been terminated, or it has gone idle without needing anything from the client. An error report ends nothing, and neither does an idle state in which the session waits for the client. The Anthropic Java SDK, where the feature sits under `client.beta()`, tests the first exit with `isSessionStatusTerminated()`. The second combines `isSessionStatusIdle()` with a false result from `isRequiresAction()`.

```java
boolean done = event.isSessionStatusTerminated()
    || (event.isSessionStatusIdle()
        && !event.asSessionStatusIdle().stopReason().isRequiresAction());
if (done) break;
```